**Code review question: any downside to zero SDK retries on Claude fast mode requests?**

There is one to handle. Setting `max_retries` to `0` (`maxRetries` in TypeScript) is the way to make a `speed: "fast"` request fail immediately on a rate limit error so you can fall back to standard speed. The setting isn't specific to rate limits, though. It also disables the SDK's retries for other transient errors, such as overloaded and internal server errors.

Check that the fallback code resends the request itself after those errors. In the Python SDK, that means resending after `anthropic.APIConnectionError`, or after an `anthropic.APIStatusError` with a `status_code` of 500 or above, up to a fixed number of attempts.